**Does a warning block a plugin release?**

A warning from the content scan blocks nothing. In a Claude Enterprise organization with scanning on, a plugin version whose scan finished with a warning is treated like one that passed: the scan does not withhold the plugin, and the Plugins API allows the version to be served. The same holds for a version never scanned, such as one stored before scanning was enabled. Members get the plugin only if its installation settings also allow it. In `content_scan`, these states read `completed` with `warn`, `completed` with `pass`, and `null`.